# Recipe: extracting product data as JSON with the Claude Messages API

**Goal.** A nightly job turns free-text product descriptions into records with a name and a price, using `POST /v1/messages`.

**Request.**

```json
{
  "model": "claude-sonnet-5-6",
  "max_tokens": 512,
  "service_tier": "standard_only",
  "output_config": {
    "effort": "low",
    "format": {
      "type": "json_schema",
      "schema": {
        "type": "object",
        "properties": {
          "name": {"type": "string"},
          "price": {"type": "number"}
        },
        "required": ["name", "price"]
      }
    }
  },
  "messages": [{"role": "user", "content": "Oak desk lamp, now 39.50."}]
}
```

**Output shape.** Structured outputs are requested through `output_config.format`. Its `type` is `"json_schema"`, and its `schema` field carries the JSON schema of the desired result, here an object with two properties.

**Effort.** The sibling field `output_config.effort` states how much effort goes into the response. The scale runs `low`, `medium`, `high`, `xhigh`, `max`. Since upper levels may analyze more thoroughly but take longer, this simple extraction starts at `low`, and the level can be raised if the results call for it.

**Capacity.** `service_tier` chooses between priority capacity, if available, and standard capacity. The job runs overnight with nobody waiting, so it sends `"standard_only"`. The only other accepted value is `"auto"`.

**Region.** The request has no `inference_geo`. That optional parameter specifies the geographic region for inference processing, and without it the `default_inference_geo` of the workspace applies. Adding the field to a request selects a region for that request.